**Cowork (local mode) and its task data**

Cowork (local mode) is Cowork running as a local session in Claude Desktop rather than in the cloud. It stores task data on each member's computer. For an organization that runs it under the HIPAA configuration, securing and deleting that data is the organization's responsibility. Claude Desktop automatically removes most inactive task folders under that configuration, but other locations, such as the Cowork files folder, aren't deleted automatically.